Disabling the Compliance API does not delete anything that it had already captured. Events recorded before the Compliance API was turned off are kept. When the Compliance API is turned back on, recording resumes. The loss is limited to the period in between, because activity that isn't recorded while the Compliance API is off can't be recovered later.